Going one loop beyond the previous record, a nine-loop scattering amplitude was calculated starting from nothing more than a simple prompt. The result was verified by a physicist who had taken part in setting the record it surpassed. Anthropic reported this physics example on December 15, 2026, and attributed the computation to Claude Science, its product for scientific research.